**Code Review for Claude Code: billing and duration**

Code Review for Claude Code is billed separately through usage credits, and its usage doesn't count against the included usage of the organization's Team or Enterprise plan. The cost of reviewing a GitHub pull request (PR) scales with the PR's size and complexity. Reviews complete in 20 minutes on average. Organizations with zero data retention enabled can't use the feature.